The Candid connector, a beta integration that lets Claude on paid plans search Candid's nonprofit data, returns better results with three habits. First, describe the work and not just keywords, as in "organizations helping homeless youth find permanent housing." Second, combine several filters, as in "Healthcare nonprofits in Texas with Platinum transparency seals," where Platinum is the Candid seal for the most comprehensive information. Third, ask follow-up questions, such as "Are there similar organizations in other states?"